**Questions and answers: data and access with Claude connectors**

*Is connector traffic encrypted?*
Yes. All data transfers through Claude's connectors, its links to outside apps and services, are encrypted.

*Can a connector sync content I couldn't otherwise see?*
You can sync to Claude only the content that you have permission to view at its origin.

*Our Enterprise plan uses the US-only inference setting. Does it cover connected services?*
No. That setting governs where Claude's inference runs. A connected service processes data on its own infrastructure and under its own terms, and that infrastructure may be outside the United States.

*Why can't I share a chat in my project?*
On Team and Enterprise plans, your organization may have turned off "Share chats that use connectors." Chats that use connectors or synced content then can't be shared, and if the project has synced content, this applies to all of its chats.

*Why does my work account produce "This corporate identity belongs to an Enterprise that manages access through their own Claude account"?*
Its email domain has been verified by an Enterprise organization that allows connections only from its own Claude accounts. Connect the service while signed in to that organization's Claude account. Without such an account, contact your admin for access.

*How do I check or end a connection?*
Select the service in the Connectors section to review its permissions. "Disconnect" appears on the connector's page or in its three-dot menu. Your account with the service itself is not deleted when you disconnect.